**Giving a Claude rollout an owner and a place to talk**

Staff at a nonprofit adopting Claude need someone leading the effort and somewhere to bring questions. The recommended setup is to pick an implementation leader and have that person complete adoption training, to create office hours and channels in Slack or Teams with designated ownership, and to admit challenges early while keeping communication open. These practices belong to Phase 1, Foundation, in the Claude for nonprofits admin guide.